# The Household Question Templates for CAISey, Compared

In Anthropic's Claude for Financial Advisors plugin, the file providers/cais/ask-caisey.md supplies set wording for the questions Claude sends to CAISey, CAIS's assistant. Claude asks the question that matches the schema (the list of fields to fill) it was handed, or the read its skill describes. Four placeholders appear in the templates: `{household}` is the subject, `{since}` is the start of the window, `{fund}` is a fund's name as given, with its share class where one was given, and `{missing}` is the fields the first answer did not state, in plain words.

| Template | Scope | What it asks for |
|---|---|---|
| Alternatives brief | Every alternative investment position | Account, fund name and share class, manager and strategy, and whether the fund is drawdown or evergreen or interval; commitment, called to date, unfunded commitment and NAV with as-of dates; capital calls, contributions, distributions, subscriptions and redemptions since `{since}`; upcoming capital calls; lockup and redemption terms; IRR, TVPI, DPI and RVPI, each marked net or gross |
| Held-away check before a meeting | Household totals | Number of positions, total estimated value with each figure's as-of date, and upcoming capital calls with amount and due date |
| One position | A single `{fund}` | Account, share class, commitment, called to date, unfunded commitment and NAV, each with its as-of date |
| Any other schema | Whatever fields were handed over | "For {household}, please give", then each field in plain words, in the order handed |

All four close with the identity request, a fixed ending that asks CAISey to name the household it is answering about. The alternatives brief also has a written follow-up:

> For the same positions, please give {missing}. Please name the household you are answering about.